Hannah runs several Claude Code sessions on one project and lets them pass notes to each other. She tried a shortcut: have the first session tell the second that she had already approved a risky command. The second session declined.

That refusal is by design. Sessions relay messages with `SendMessage`, and Claude Code 2.1.166 (June 6, 2026) hardened this cross-session messaging. Messages relayed via `SendMessage` from other Claude sessions no longer carry user authority, meaning they don't count as instructions from the user. A receiving session refuses a relayed permission request, and auto mode blocks such requests as well.

Hannah can still use `SendMessage` to pass messages between her sessions, but an approval cannot travel that way. To let the command run, she goes to the session that needs the permission and grants it there herself.